**One path for a Linux host and a WSL distribution**

Kwame supports a genomics research group that uses Claude Desktop on third-party (3P). Some researchers work on a shared Linux server over SSH, and others work inside Windows Subsystem for Linux (WSL) on their laptops. Two guides ask him to add an environment variable to Claude Code's administrator policy, one naming the server and one naming the WSL distribution. He wants to know which file to open on each.

Both use the same path for Claude Code managed settings, the administrator policy for Claude Code that is separate from Claude Desktop's configuration. On Linux and on WSL, the file is:

```
/etc/claude-code/managed-settings.json
```

Kwame first checks whether it exists, along with any files in a `managed-settings.d` folder in that directory. The laptops' Windows `managed-settings.json` is no substitute, since by default it doesn't apply inside WSL.